Out of habit, Lena keeps automated changes apart from her main checkout by starting every Claude Code session in a worktree. Tonight she wants to hand off a documentation overhaul on her team's Linux dev box and go offline for the evening.

Her habit works against her here. She is using an SSH session in Claude Desktop, which runs Claude Code on the remote dev box and can keep a task going after she closes her laptop, goes offline or quits Desktop. Edits in a worktree, however, can fail while Desktop is disconnected from the remote machine. A session that loses the ability to edit may not finish the overhaul.

For a task that will run while Desktop is disconnected, Lena should start the SSH session without a worktree. She makes that choice when she starts the session, before sending the task and leaving.